# What the Model Context Protocol Is and Who Takes Part in It

An application built on a large language model (LLM) needs some way to reach data and tools that live outside the model. The Model Context Protocol (MCP) is an open protocol for that integration. It offers one standardized way to connect LLMs with the context they need, and it applies equally to an AI-powered IDE, an enhanced chat interface or a custom AI workflow.

Applications use MCP for three things. They share contextual information with language models, they expose tools and capabilities to AI systems, and they build composable integrations and workflows.

## The three roles

Communication in MCP (specification version 2026-07-28) takes the form of JSON-RPC 2.0 messages, and it involves three parties:

- A **host** is the LLM application, and it initiates connections.
- A **client** is a connector within the host application.
- A **server** is a service that provides context and capabilities.

Note that the client is not the application as a whole. In a chat application that uses MCP, the chat application is the host, the connector inside it is the client, and the service supplying data or tools is the server.

## A precedent from development tools

Part of the inspiration for MCP comes from the Language Server Protocol. That protocol standardizes how support for programming languages is added across a whole ecosystem of development tools. MCP does something similar in a different field: it standardizes how additional context and tools are integrated into the ecosystem of AI applications.